**Decision guide: choosing a command layout for a Claude Code plugin**

The component-patterns reference in the plugin-structure skill, part of Anthropic's plugin-dev plugin, offers three layouts for the command files of a Claude Code plugin. The questions below follow its criteria.

**Does the plugin have 5-15 commands, all at the same abstraction level, with no clear categorization?** Choose the flat structure. Files such as `build.md`, `test.md` and `deploy.md` all sit in a single `commands/` directory. The layout is simple to navigate, needs no configuration and gives fast discovery.

**Does it have 15+ commands, clear functional categories or different permission levels?** Choose the categorized structure, which uses multiple directories for different command types. The reference lists three advantages: organization by purpose, easier maintenance and the ability to restrict access by directory. Each directory is listed in the `commands` array of the plugin manifest:

```json
{
  "commands": [
    "./commands",
    "./admin-commands",
    "./workflow-commands"
  ]
}
```

**Does it have 20+ commands, multi-level categorization or complex workflows?** Choose the hierarchical structure, which nests subdirectories such as `ci/`, `deployment/` and `management/` inside `commands/`. This choice carries a warning: Claude Code doesn't support nested command discovery automatically. Each subdirectory has to be listed as a custom path:

```json
{
  "commands": [
    "./commands/ci",
    "./commands/deployment",
    "./commands/management"
  ]
}
```

For the hierarchical layout, the stated advantages are maximum organization, clear boundaries and a scalable structure.